**If I send three limit changes for a workspace in one request and get an error, can I assume none of them went through?**

Only when the error comes from validation. The Set Workspace Rate Limits endpoint of the Claude Rate Limits API works in two stages. First it checks the entire request. A single invalid entry in the `limits` array makes the call fail with a 400 error, and nothing is modified.

Once validation passes, the entries are applied one by one. A failure at that stage returns an error, yet the entries processed earlier remain in place. If the third of your three changes fails while being applied, the first two are kept. Sending the same request again is safe, since every entry sets or clears an absolute value. Claude Platform on AWS doesn't offer this endpoint.